Nine states named in the anthropics/healthcare fraud-detection skill's REFERENCE-DATA.md do not deliver their Medicaid policy as PDF. For Ohio, Maryland, Oregon, Oklahoma, Montana and Rhode Island, the instruction is to save the rendered text of the page, because their rules exist only as HTML chapters. The other three, ME, AR and MO, call for a `curl` download followed by conversion through `pandoc` or `libreoffice --convert-to txt`, since they publish in DOCX.